**Q: Claude Code quit on me after I didn't approve my organization's managed settings. I figured it would just carry on without them. Was that a crash?**

It was a deliberate exit. If the managed settings from your organization aren't approved, Claude Code closes and leaves them unapplied. It reports this with:

```
Managed settings were not approved; exiting without applying them.
```

The message confirms two things: the settings didn't take effect, and Claude Code stopped as a result of the missing approval. Continuing the session with the settings skipped is not what happens in this case.